After a ninety-minute livestream, a fitness coach named Dana wants something her followers will actually watch on their phones. The full recording is far too long and is shot wide. Cardboard, an AI video editor available as a plugin in the Claude marketplace, covers this according to its listing. The listing says Cardboard can cut a long video down to its best moments and can turn it into a vertical Reel, Short or TikTok. It also says Cardboard can pull highlights from hours of footage, which would apply if Dana had several streams to draw from. In the Cardboard app she describes the video she wants, and the edit plays in the chat for her to review.